**My LBO won't calculate because of a circular reference, and one debt tranche goes negative. How would the lbo-model skill handle these?**

Both problems appear in the common-errors table of Anthropic's lbo-model skill (model-builder plugin, financial-services repository).

For circular reference errors, which stop the model from calculating, the fix is to use beginning balances for interest-type calculations. That breaks the circle in which interest feeds cash flow, cash flow feeds paydown, and paydown feeds the ending balance that interest would otherwise reference.

For negative balances where they are impossible, the cause is paying or using more than is available. The skill's fix is to apply MAX(0, ...) or MIN functions appropriately.